**Q: My MCP server runs as a hosted service rather than something people install. Can the MCP Registry list that kind of server?**

Yes. The MCP Registry (currently in preview) calls this a remote server and supports it through the `remotes` property in `server.json`, the file that describes your Model Context Protocol server. `remotes` is an array, and each entry carries a `type`, which names the transport, and a `url`, which gives the endpoint:

```json
"remotes": [
  {
    "type": "streamable-http",
    "url": "https://analytics.example.com/mcp"
  }
]
```

One requirement is mandatory: a remote server MUST be publicly accessible at the URL you specify. An endpoint that the public cannot reach does not meet that rule.